# Test plan for an Access Transparency log verifier

These cases exercise a program that checks an organization's Access Transparency transparency log, the beta, append-only Merkle tree that Anthropic serves through the Compliance API. A *checkpoint* is a signed statement of the log's state, and a *leaf* is one committed event.

| # | Setup | Expected behavior |
|---|---|---|
| 1 | Access Transparency is enabled, no event has been recorded since, and every log endpoint returns `404` | Report "log not created yet", not tampering |
| 2 | An Activity Feed event carries `transparency_log_leaf_index` of 0, and no proof has been checked | Mark the event as unverified |
| 3 | A fixture removes or edits an event that the saved checkpoint covers | Fail |
| 4 | A fixture serves a history unlike the one served on the previous run | Fail |
| 5 | A fixture only adds entries at the end | Pass |
| 6 | A checkpoint is signed only by keys missing from Anthropic's published key fingerprints | Do not accept it as Anthropic's |

**Case 1.** Anthropic creates the log when the first Access Transparency event after enablement is recorded, so eligible customers who have just enabled the feature see `404` until then.

**Case 2.** An event is appended as a leaf first and served on the feed second, labeled with its zero-based position, so 0 is a valid index. The index is a pointer. Only a verified inclusion proof, which shows the event at that position under a checkpoint, justifies calling it committed.

**Cases 3 to 5.** Appending is the only permitted change. Deletion, rewriting, a substituted history, or insertion into already verified history must never pass.

**Case 6.** The verifier keys endpoint delivers the checkpoint-signing public keys in-band. A signature by a key on the published fingerprints list is what proves that a checkpoint came from Anthropic's log.